**Allow a version past the scan: what it covers and who can do it**

Allowing a version is an override within Claude Enterprise's skill and plugin security scanning. It does one of two things: it lets through a skill or plugin version that the scan blocked, or it removes the warning from a version that received one. The action is available where the version's banner shows the option. Permission is limited to an Owner, a Primary Owner, or a member with a custom role in which **Libraries** is set to **Can manage**.